A freelance developer builds analytics integrations for several clients, and each one has chosen a different vendor. One uses Mixpanel, another PostHog, and a third is on Amplitude. He is tired of writing each wrapper by hand and wonders whether one tool covers them all.

According to its listing in the Claude plugin marketplace, the Product Tracking Skills plugin generates production-ready SDK wrapper code for 25+ analytics platforms. The listing names Segment, Amplitude, Mixpanel and PostHog among them, so his three clients' vendors are included. SDK wrapper code is code that wraps a platform's software development kit for use in the product. He gets it from the /product-tracking-implement-tracking skill, and one prompt that the listing suggests for this step is "generate Segment implementation code from our tracking plan".